Resources in the Model Context Protocol (MCP) are a way for an MCP server to expose information that a client application can place directly into a prompt. The alternative would be to have the AI model issue tool calls to reach the same data. With a resource, the client fetches the content from the server and includes it in the prompt it sends, so no tool call is needed to get at that information. This makes resources a more efficient way to provide context to AI models.